**`claude_code.tool_decision`**

`claude_code.tool_decision` is the OpenTelemetry event that Claude Code logs when a tool permission decision is made. Its `tool_name` attribute names the tool, for example "Read", "Edit", "Write" or "NotebookEdit", and `decision` is either `"accept"` or `"reject"`. The event has a gap: most Read, Write and Edit calls refused by a `Read` or `Edit` deny rule don't send it, even though Claude Code still refuses those calls.